For a farm co-op's yield dashboard, a developer wants the scripts Claude writes in its sandbox to call the co-op's own weather and soil lookup tools. His requests declare `code_execution_20250825`.

That ability is programmatic tool calling, meaning tools are called from within the sandbox, and the code execution server tool gains it with `code_execution_20260120`. He changes the `type` in the `tools` array. No beta header is needed, though supported models vary by tool version.

The other versions differ in specific ways. `code_execution_20260521` discloses the per-cell time limit in the tool description. Both 2026 versions are capability-keyed, so they and the older version they build on are current, and he upgrades only for a capability he needs. `code_execution_20250825` is the version that added Bash and file operations. The legacy `code_execution_20250522` supports only Python.